**Which release of the ant CLI has the command for managing agents as code?**

That is version 1.30.0. Anthropic announced it in its changelog on September 3, 2026, in an entry titled "Manage agents as code with ant apply." Version 1.30.0 of the ant CLI, the command-line tool invoked as `ant`, added the new command:

```
ant apply
```

Managing agents as code means that agents, environments, skills, memory stores, and deployments are described in files in a repository. The developer runs `ant apply` and approves the plan that the command prints. The command also writes a lockfile called `claude-lock.json`, which is meant to be committed.